**New to this. I have a string in memory and want Claude to cite from it. What does the JSON look like? Do I need to upload it somewhere first?**

Uploading is optional. For Claude API citations, a plain text document can be supplied inline or by the `file_id` of a Files API upload. The inline form is a `document` block with a `text` source, placed in the message content of a Messages API request:

```json
{
  "type": "document",
  "source": {
    "type": "text",
    "media_type": "text/plain",
    "data": "Plain text content..."
  },
  "title": "Document Title",
  "context": "Context about the document that will not be cited from",
  "citations": { "enabled": true }
}
```

Your string goes in `data`, and `media_type` is `text/plain`. The `title` and `context` fields are optional. Both are passed to the model, but they aren't used as cited content.